**When was an integration enabled, disabled or reconfigured?**

Enabling a Google Drive integration for a Claude organization is logged as `claude_gdrive_integration_created`, and enabling a GitHub integration as `claude_github_integration_created`. Disabling them produces `claude_gdrive_integration_deleted` and `claude_github_integration_deleted`. A configuration change produces `claude_gdrive_integration_updated` or `claude_github_integration_updated`. These records come from the Compliance API's activity feed, where the `activity_types[]` parameter on `GET /v1/compliance/activities` filters results to the chosen types.